Plain `user.message` events drive Claude Managed Agents (beta) sessions that are conversational, as well as agents that field a stream of questions or requests, such as Q&A agents, support agents and solvers. These agents should not get an outcome (a rubric-graded goal) for each answer. Checker agents and re-check loops in the client are ruled out too, and that holds no matter how important accuracy is to the application.